A screenwriting tool on Claude Sonnet 5.5 offers two buttons: "try an alternate ending from here" and "start a new project using these ideas". The developer wants the model's earlier reasoning to follow the writer in both cases.

Only the first can keep it. Sonnet 5.5 has preserved thinking, where the Claude API ties every `thinking` block to the system prompt, tools and messages that preceded it, and reasoning cannot be carried into a new conversation.

The alternate ending is a branch. If it replays the history unchanged up to the fork and appends new turns from there, its thinking stays valid. The new project is a different conversation, so it starts from a summary: her code writes the ideas into a plain user message and copies no thinking blocks across.